**Q: I'm making a chat window where Claude can call my functions and the reply appears bit by bit. Never done either. Will the `claude-api` skill help with both?**

It covers both for the Messages API. Letting Claude call your functions is known as tool use, or function calling. For that, the skill pairs conceptual foundations with examples in your project's language, and it includes the tool runner, which is in beta, where one is available.

Showing a reply bit by bit is streaming. The skill has implementation details for building chat UIs and for handling incremental display. The `claude-api` skill is an open-source Agent Skill, and it comes bundled with Claude Code.